A community radio station runs its scheduling agents on a self-hosted Claude Managed Agents server and points outgoing mail at a donated machine in the studio closet. The volunteer developer expects notices about high-risk sessions, which risk detection emails when a daily check finds new ones. The server log holds this text instead: `the server does not offer the upgrade`.

The upgrade in that message is STARTTLS, the step that switches a mail connection to TLS encryption, and the mail server isn't offering it at the configured address. There are two ways out. The developer can set `mail.port` to a port that offers STARTTLS, or set `mail.host` to a different mail server that offers it. The `check-mail` command shows this error too. Whichever route he picks, the Managed Agents server needs a restart afterward.